**The run_test_case function**

`run_test_case` handles a single test case in the Python evaluation pipeline of the Claude Academy course "Claude with Amazon Bedrock". It first calls `run_prompt`, the function that merges the case into the prompt template and gets Claude's output. It then grades that output and returns a dictionary with three keys: `output`, `test_case` and `score`. In this first version, grading is still a TODO and the score is fixed at 10.

```python
def run_test_case(test_case):
    output = run_prompt(test_case)
    # TODO - Grading
    score = 10
    return {"output": output, "test_case": test_case, "score": score}
```